**Q: So I've got my Amazon Bedrock API key exported as `AWS_BEARER_TOKEN_BEDROCK`, I pointed the Anthropic Terraform provider at Bedrock, and it just stops on me. What's going on, and how is it meant to authenticate?**

A: That variable is enough to stop the run. Claude Managed Agents doesn't accept an Amazon Bedrock API key, so with `platform = "bedrock"` the provider stops whenever `AWS_BEARER_TOKEN_BEDROCK` is set. Unset it. On Bedrock, the provider takes its credentials from the AWS default credential chain, or from the AWS profile that you name in `aws_profile`. It also stops if those credentials belong to an account other than the one in `aws_account_id`, so check that as well.